**Q: Is `user-profiles-billing-2026-10-01` some kind of credential or customer ID? It turned up in a code review and I couldn't place it.**

Neither. It's a Claude API beta header value. Beta headers give a request access to experimental features and new model capabilities before those become part of the standard API.

This particular one is required for Linked billing, the beta Claude Platform OAuth feature that lets a customer link their Claude organization to your OAuth app and pay for the usage they cause in your product. Only requests that send the `billing_policy` field need it. Customers are represented separately, by user profiles, which are records in your organization that each stand for one customer.